The Default Workspace is among the workspaces affected when a Claude Platform vendor accepts the Platform Zero Data Retention terms. Acceptance switches on zero data retention (ZDR) access to the models the terms cover in every workspace that lacks 30-day retention. Customers of the vendor whom Anthropic hasn't approved would then get ZDR there. Traffic must therefore be separated before acceptance, unless the vendor uses only a model for which Anthropic gave a later date.